You scale a Deployment to zero replicas for a self-hosted Claude Managed Agents upgrade on Kubernetes, and it starts again. A deployment management tool can cause this, and it can also revert the edits that you make. Prevent it before stopping any work, and keep the precaution in place until the deployment is running again and the tool's source agrees with what was deployed. The precaution is turning off automated sync in Argo CD or the equivalent tool.